SEP-2567 (created 2026-03-11) requires HTTP Model Context Protocol (MCP) servers that use the `Mcp-Session-Id` header to migrate to explicit handles, which are server-minted IDs that the model carries between tool calls. The proposal calls the migration mechanical and lists three steps:

1. Replace the session-scoped state map with a handle-keyed state map.
2. Add a `create_*` tool.
3. Add the handle as a parameter to the stateful tools.